**`disable-model-invocation` and `skillOverrides` in Claude Code**

Setting `disable-model-invocation` to `true` in a Claude Code skill's frontmatter keeps that skill's description out of Claude's context. By default, skill descriptions load at session start and are present in every request. Add this line to the frontmatter:

```yaml
disable-model-invocation: true
```

For a skill you didn't write, set `skillOverrides` in settings. It has the same effect and requires no edit to the skill's file.